Getting from a scan to a fix takes more than a list of findings: the findings need checking, and someone needs a patch to work on. Anthropic's product for this sequence examines a codebase as a security researcher would, and every finding is validated before the security team receives it. The output includes a targeted patch that can be opened in Claude Code and worked through there. The product that does this is called Claude Security.